"Extract Common Functionality" is a rule in the Python MCP server guide of Anthropic's mcp-builder skill (anthropics/skills repository), which says an implementation MUST prioritize composability and code reuse. The rule has five parts: create reusable helper functions for operations used across multiple tools, build shared API clients for HTTP requests, centralize error handling logic in utility functions, extract business logic into dedicated functions that can be composed, and extract shared markdown or JSON field selection and formatting functionality.